`display_name` and `metadata` are the only fields a vault file may contain when you manage Claude API vaults with `ant apply`, and `metadata` is optional. The file is YAML and lives in `vaults/`. Vault files call for `ant` CLI version 1.34.0 or later. A vault has no text field, so a Markdown version of the file is refused if it includes prose.

```yaml
display_name: Review vault
```